Billing reports, billing invoice reports, daily usage figures and cloud recording usage are all available through Zoom report APIs. The same holds for telephone reports, remote support, upcoming events, operation logs, sign-in and sign-out activity, and reports of active or inactive hosts. Among Zoom's classic OAuth scopes, `report:read:admin`, described as "View report data", lists every one of these APIs, according to the oauth skill's reference file in the Zoom plugin from anthropics/knowledge-work-plugins.